By day, a librarian watches a catalogue-cleanup agent and answers its requests to run tools. The same Java job also runs at 3 a.m., and the developer is tempted to wave everything through overnight so that it finishes.

In Claude Managed Agents, the allow-or-deny choice for a paused tool call is logic the developer writes. A function such as `approve(event)` is not part of the Anthropic Java SDK; it either asks a person or applies the developer's own rule. When the run is unattended, it should deny.

```java
// approve(event) is yours: ask a person, apply a rule, deny when unattended
var result = approve(event)
    ? BetaManagedAgentsUserToolConfirmationEventParams.Result.ALLOW
    : BetaManagedAgentsUserToolConfirmationEventParams.Result.DENY;
```

That value goes into `.result(...)` on the confirmation event, beside `.toolUseId(call.id())`. The overnight job therefore still answers each paused call, and its answer is `DENY`.